A graphic designer has been hired to style a wealth firm's quarterly client document. To plan the layouts, she needs to know which parts appear, in what order, and how much room each one gets.

The report structure in the client-report skill, from Anthropic's anthropics/financial-services repository, has nine parts:

1. Cover page (client name, period, firm logo)
2. Executive summary (1 page)
3. Performance summary (1-2 pages)
4. Allocation overview with charts (1 page)
5. Holdings detail (1-2 pages)
6. Market commentary (1 page)
7. Activity summary (1 page)
8. Planning notes (1 page)
9. Disclosures and disclaimers (1 page)

Only the performance summary and the holdings detail are given a range, so those are the two layouts that must work on either one page or two. The skill sets the full PDF report at 8-12 pages with firm branding.